**Q: I'm new to the Zoom Meeting SDK on Windows and want captions in my app. What is the very first piece of code I should write?**

Start with a caption event listener. That is Step 1 in the Windows captions guide of the Zoom plugin, a partner-built Claude plugin in Anthropic's knowledge-work-plugins repository. The listener is a C++ class that derives from `ZOOMSDK::IClosedCaptionControllerEvent` and overrides its virtual callbacks, the functions that are called when caption and transcription events happen. The guide's example names the class `ClosedCaptionControllerEventListener`. Here is a shortened version, with most callbacks left out:

```cpp
class ClosedCaptionControllerEventListener 
    : public ZOOMSDK::IClosedCaptionControllerEvent {
public:
    virtual void onAssignedToSendCC(bool bAssigned) override;
    virtual void onCaptionStatusChanged(bool bEnabled) override;
    virtual void onStartCaptionsRequestApproved() override;
};
```

The full example overrides thirteen callbacks, covering manual captions, live transcription, language changes and requests.